A film-production studio uses Claude to break scripts into shot lists. The line producer asks to see the charges for that project, and the admin tries to grant her a finance-viewing role on just that project's area of Claude Platform, without success.

The role in question is Workspace Billing, which lets a member view a workspace's billing information. A workspace is the area that holds one project's API usage within an organization. Workspace Billing cannot be assigned manually. It is inherited from the organization billing role, and there is no other way to get it.

To give the producer this role, the studio would make her an organization billing member. The effect is wider than one project, because organization billing members automatically receive Workspace Billing access to all workspaces in the organization.